Label checks belong to Inference hooks, and their job is to allow or deny an upload according to its Microsoft Purview sensitivity label, a file classification such as Confidential. The Compliance API plays a different role with the same labels: its `purview_sensitivity_labels` field, in beta for Claude Enterprise organizations, shows which labels a file had at upload.